A coding-bootcamp instructor needs the opening cell of a notebook for a lesson on agents that visit websites. It has to be short enough for students to type by hand.

The smallest useful request uses Claude's browser use tool with Anthropic's Python SDK and claude-opus-5-6:

```python
import anthropic

client = anthropic.Anthropic()

response = client.messages.create(
    model="claude-opus-5-6",
    max_tokens=2048,
    tools=[{"type": "browser_toolset_20260801"}],
    messages=[
        {
            "role": "user",
            "content": "Open example.com/docs and tell me how to get started.",
        }
    ],
)
print(response)
```

The `tools` entry carries only a `type`, with no `name`. Students should expect the printed response to end with `stop_reason: "tool_use"` and to contain tool calls. No page opens at this point, because the application has to execute those calls in its own browser, which makes a natural second cell for the lesson.